Showing a user the text of a block that was cut off at a pause means reading `incomplete_content` or the block's stream events (except at a `refusal` stop, where that output shouldn't be shown). The value the client keeps for continuing the turn is no help for display, as its holder can't read the output it contains. That opaque value is the resumption token of Resumable Messages, a Messages API beta on select models.